Tomás runs operations for a design studio that has just created a Slack channel for a new client project. He wants the studio's Claude Tag Bundle available there and wonders whether one call will both prepare the channel and connect the Bundle.

It will not. The Attach Bundle endpoint in the Claude platform's beta organization API connects a Claude Tag Bundle to a Slack channel or a Slack workspace:

```
POST /v1/organizations/claude_tag/bundles/{bundle_id}/targets
```

The channel or workspace named in the request must already be set up, because attaching never sets a channel up. Tomás therefore has two steps in a fixed order: first make sure the project channel is set up, then send the POST with the Bundle's identifier as `bundle_id`. The attachment is represented by a Bundle Target.